`org_user_deleted` and `org_user_left` are the two Compliance API activity types for a member's departure from an organization. The first means the user was removed from the organization, and the second means the user removed themselves. A related type, `org_user_shares_retained`, records that a member left or was removed while projects, skills, plugins or chats they had shared were still shared, and that those shares were kept. All three appear in `GET /v1/compliance/activities`.